**"Answer briefly." is two words. Can adding that as a `system` prompt late in a chat really cost Claude its earlier reasoning?**

It can. With preserved thinking on the Claude API, each thinking block must pass the prefix check, which fails if content before the block changed after Claude produced it, and `system` counts. Take three turns on `claude-opus-5-6`, each sent with the beta header `thinking-binding-controls-2026-08-01` and `thinking.block_binding.prefix_mismatch_behavior` set to `"drop_block"`. Put `system="Answer briefly."` on the third request alone, and that response's `input_transformations` array reports both earlier blocks as dropped:

```text
thinking_dropped messages.1.content.0 prefix_binding_mismatch
thinking_dropped messages.3.content.0 prefix_binding_mismatch
```

You may see fewer entries, because with adaptive thinking `claude-opus-5-6` can skip thinking on a turn.